**What a leaked routine trigger credential can do**

Someone who obtains the secret that a CI pipeline uses to trigger a Claude Code routine can start runs of that one routine. They cannot read anything with it, cannot reach the account's other routines, and cannot get at account data. The damage stays this narrow because the credential is a bearer token scoped to a single routine, the `sk-ant-oat01-` token used by the routine fire endpoint. Routines are saved, unattended configurations on Claude Code on the web, and the endpoint is experimental, so how its tokens behave might change.